GDPR enforcement against US companies is hard to follow by feed, because the regulator that Anthropic's reg-feed-watcher catalog considers critical for it had no public RSS located as of May 2026. That regulator is the Irish DPC (Data Protection Commission), which the Regulatory Source Catalog in the regulatory-legal plugin of claude-for-legal calls the lead data protection authority for most US tech firms. Its suggested remedy is change detection or an email subscription for the HTML page `https://www.dataprotection.ie/en/news-media/latest-news`.